Speeding up development workflows was the original aim of an internal tool that Anthropic engineers built. An architecture meant for software development complexity then turned out to suit general-purpose agent creation, so the tool became an effective agent-building framework without that having been intended. This is the history that the `claude_agent_sdk/README.md` file in anthropics/claude-cookbooks gives for the Claude Agent SDK.